A solo developer running a Claude-based property-listing writer prefers web forms to the command line. Google Cloud's form for a new encryption key shows several dropdowns, and he does not know which values Claude expects.

For customer-managed encryption keys (CMEK) with Google Cloud KMS, he goes to the **Key management** page in the Google Cloud console and opens or creates a key ring. He clicks **Create key**, enters a name, and selects:

- **Protection level:** HSM
- **Key material:** Generated key
- **Purpose:** Symmetric encrypt/decrypt
- **Algorithm:** Google symmetric key

The required organization label is on the same form. Under **Additional settings**, he clicks **Add label** and enters:

- **Key 1:** `anthropic-org-<ORGANIZATION_UUID>`
- **Value 1:** `true`

`<ORGANIZATION_UUID>` stands for his Anthropic organization ID in lowercase. Clicking **Create** finishes the key.